Devon spent an afternoon tuning his own Claude Code cloud setup for a data pipeline. A week later his company announced that everyone would move to a common configuration, and now he can't start sessions in the one he built. He wonders whether it's gone.

It's still there. What Devon built is a personal environment: an Anthropic-hosted cloud environment that belongs to one person. When an Owner on a Team or Enterprise plan turns off personal environments, members' existing ones remain saved. Devon can find his under **Settings > Code**, at https://claude.ai/settings/claude-code#cloud-environments.

Being saved doesn't make it usable for new work. As long as the setting stays off, new sessions, cloud scheduled task runs, and project threads can't start in it, so Devon selects a shared or self-hosted environment for those.